**Users asked to sign in again whenever the token expires**

Repeated gateway sign-ins at each token expiry in Claude Desktop on 3P can come from a custom scope list that lacks `offline_access`. In ID-token mode, the default bearer type, the app leaves administrator-set scopes without that addition. Fix it by writing `offline_access` into `scopes` in `inferenceGatewayOidc` (a deprecated key that still works). With no `scopes` value at all, the browser sign-in already asks for `openid profile email offline_access`.

```json
"bearerTokenType": "id_token",
"scopes": "openid profile offline_access"
```